A developer maintains a trivia app and is moving it from Claude Fable 5.1 to Claude Fable 5.2. He has drafted a release message promising players that questions will now cover newer events, assuming a higher version number brings later knowledge.

That promise would be wrong. Claude Fable 5.2 and Claude Fable 5.1 share the same knowledge cutoff, the date where a model's training data ends: both were trained on data up until June 2026. Switching between them does not extend how recent the model's knowledge is. Either one may be unaware of events after June 2026 and may not have accurate information if asked about them. A move from Claude Fable 5, whose data ends in January 2026, to either 5.1 or 5.2 would be the change that actually shifts the cutoff.